Several engineers at Daniel's company turn out to be signed in to Claude Code with personal accounts on work laptops, and he wants everyone using the company's organization. Two keys in Claude Code managed settings pin both the way people log in and the organization they log in to:

```json
{
  "forceLoginMethod": "claudeai",
  "forceLoginOrgUUID": [
    "xxxxxxxx-xxxx-xxxx-xxxx-xxxxxxxxxxxx"
  ]
}
```

With `forceLoginMethod` set to `"claudeai"`, only claude.ai logins are allowed. `forceLoginOrgUUID` narrows that further to the organization whose UUID is in the array, so Daniel replaces the placeholder with his own organization's UUID. He deploys the JSON as `managed-settings.json`, through MDM, or through server-managed settings, and it applies to every machine or account that the deployment reaches.